**Q: As I understand it, the Lindo AI extension for Claude only generates content, so I'd still have to leave Claude for client admin. Correct?**

No. Content creation is only part of what the Lindo AI extension does. According to its listing in the Claude marketplace, the extension also lets you manage clients, assign websites, generate magic login links and allocate credits, "all without leaving the conversation." Lindo AI is a website builder platform for agencies, and those four administrative jobs sit alongside the creation of websites, pages and blog posts. You can handle both kinds of work in the same Claude conversation.